The Draup for Sales connector, listed as a plugin in the Claude marketplace, is read only. Its listing states that it retrieves Draup data and never changes anything in the user's Draup account. What a given person can reach through the connector follows that person's own Draup subscription and permissions, so access is determined user by user.